Should a Claude Managed Agents client decide what to confirm by looking up each tool's configured policy? It should not. The policy alone does not reveal which calls are waiting: an `auto` tool produces a pending call whenever the server cannot determine the permission, just as an `always_ask` tool does. The tool-use event reports the outcome for each call, so the client sends `user.tool_confirmation` exactly when that event's `evaluated_permission` field equals `'ask'`.